A packager builds a Linux distribution of his tool in which several helpers are merged into one executable that picks its behavior by name. He wants the sandbox to use his copy of one helper in place of the one that comes with the library.

Anthropic Sandbox Runtime (srt) covers this with the Linux-only `seccomp` option. Its `applyPath` points at an `apply-seccomp` binary to use instead of the packaged one, and the packaged one is still used when nothing exists at that path.

```json
"seccomp": { "applyPath": "/usr/lib/mytool/helper", "argv0": "apply-seccomp" }
```

Setting `argv0` invokes it as a multicall binary that dispatches on the `ARGV0` environment variable. That changes how the path is handled: `applyPath` is then used verbatim, with no existence check, and it must resolve inside the bubblewrap namespace where the sandboxed command runs.